**The main application loop in the Zoom plugin's Windows example**

The main application loop of the complete Windows Meeting SDK example in the Zoom plugin (anthropics/knowledge-work-plugins) runs until `g_exit` is set. It pumps Windows messages, which carry SDK callbacks, using `PeekMessage` with `PM_REMOVE`. On `WM_QUIT` it sets the exit flag and breaks. Each iteration leaves room for other work and sleeps 100 milliseconds.

```cpp
while (!g_exit) {
    MSG msg;
    while (PeekMessage(&msg, NULL, 0, 0, PM_REMOVE)) {
        if (msg.message == WM_QUIT) {
            g_exit = true;
            break;
        }
        TranslateMessage(&msg);
        DispatchMessage(&msg);
    }

    // Do other work
    std::this_thread::sleep_for(std::chrono::milliseconds(100));
}
```